**Making an exception to a network deny rule in srt**

To exempt some requests from a network deny rule in the Anthropic Sandbox Runtime (srt), adding them to an allow list does not work. Denies outrank asks, asks outrank allows, and a network `allowRead` entry leaves `denyRead` in force, even though the filesystem setting of the same name does reopen denied paths. The place for such an exception is the `unless` field of the rule entry itself, which lists what the rule leaves out, for example `"unless": ["git.example.com/my-org"]`.